**Show me the Python call that stops Claude checking two cities at once**

I'm using `claude-opus-5-6` with a weather tool. A plain-text reply is fine.

**Answer:** Pass a `tool_choice` of type `auto` with `disable_parallel_tool_use` set to `True`. In the Claude API's Python SDK:

```python
client = Anthropic()

response = client.messages.create(
    model="claude-opus-5-6",
    max_tokens=1024,
    tools=[
        {
            "name": "get_weather",
            "description": "Get the current weather in a given location",
            "input_schema": {
                "type": "object",
                "properties": {"location": {"type": "string"}},
                "required": ["location"],
            },
        }
    ],
    tool_choice={"type": "auto", "disable_parallel_tool_use": True},
    messages=[
        {"role": "user", "content": "What is the weather in Denver and Boston?"}
    ],
)
print(response.content)
```

Only the `tool_choice` line differs from a standard tool use request; your tool definitions and messages stay as they are. Claude Opus 5.6 will call at most one tool in the response, or answer in text without calling any.